**What a `bewo_` ID means and how to get one**

An ID beginning with `bewo_` tells an Enterprise Frontier Safeguards (EFS) platform that an end customer's Amazon Bedrock project was linked to their Anthropic user profile. To get there, authenticate with an Organization Admin's credential and place the profile ID in the path. Send the project's unaltered ARN as `workspace_arn` and the application token that AWS issued for the project as `application_token`. The beta header and the endpoint are:

```text
anthropic-beta: user-profiles-bedrock-workspaces-2026-10-21

POST /v1/user_profiles/{profile_id}/providers/aws/bedrock_workspaces
```